**Q: Where do I say which identity the tokens from my Anthropic federation rule should act as?**

That goes in the `target` block of the `anthropic_federation_rule` Terraform resource, which defines the identity that tokens minted through the rule act as. Currently that is always a service account. `target` has a single nested attribute, `service_account`, and it is required. Inside it, `service_account_id` is a String holding the tagged ID of the service account to mint tokens for, and the schema lists it as optional.

```terraform
target = {
  service_account = { service_account_id = "svac_01SDCCSbTxrXDpWc1phhtcfK" }
}
```